Viktor builds a Zoom app for a sports commentary duo. He wonders whether one commentator's own camera picture can include the co-host's video, or whether showing both people needs another approach.

The answer depends on the mode. In the Zoom Apps SDK Layers API, `drawParticipant` positions a participant's video feed. In immersive mode, the canvas used for Team and Presentation layouts, it can draw any participant. In camera mode, an overlay on the user's own feed, it can draw only the current user (self).

```javascript
// Camera — draw self with mirroring
await zoomSdk.drawParticipant({
  participantUUID: myUUID,
  x: 0, y: 0,
  width: 1280, height: 720,
  zIndex: 1,
  cameraModeMirroring: true  // v5.13.5+
});
```

To show both commentators, Viktor uses an immersive context, which only the meeting host can start. There he calls `drawParticipant` with each person's `participantUUID`.